**I normally append whatever the user typed to the same message as my tool results. Any time that's not allowed with async tools?**

Yes. In the Claude Messages API, the `user` message can contain only `tool_result` blocks while any of these is unfinished:

* A server tool call
* An MCP connector call
* A run of Claude's code (programmatic tool calling)

A server tool or MCP call counts as unfinished when its `server_tool_use` or `mcp_tool_use` block has no later block in the response with its `id` as `tool_use_id`.

Suppose the user types "also check last quarter" during such a stretch. Store that text on your side and send it once a response leaves none of the three unfinished.